**Q: We only call Claude through Microsoft Foundry, so Anthropic's model retirement dates aren't our concern, are they?**

They are. The dates on Anthropic's Model deprecations page apply to Microsoft Foundry, and that page also defines lifecycle terms such as Deprecated and Retired. One exception exists: Foundry can have its own date for a particular model, and in that case the Deprecation history gives the Foundry date.

When planning an upgrade, look up your model on Model deprecations, then check Deprecation history for a Foundry-specific date. Among the models offered on Foundry, Claude Opus 4.5 (`claude-opus-4-5`) is marked deprecated, so teams that deploy it should run this check.